Already running but paused, as opposed to not yet started: that is one possible state behind a Claude API response with a client `tool_use` block and a `server_tool_use` block lacking its result. Code inside the `code_execution` tool made the client call, not Claude directly, and it is waiting on the developer's `tool_result` blocks to proceed. The client block's `caller` field points to the `code_execution` block involved. This arrangement is programmatic tool calling.